**Showing deeper agents on a live dashboard**

Kwame is building an internal dashboard that reads Claude Code's stream-json output and draws a tree of what each agent is doing. His tree stopped at the first level. Whenever a helper agent started another helper, the deeper work never reached his screen.

Nested subagent forwarding closes that gap. Claude Code 2.1.219 (July 24, 2026) added it to stream-json: subagents spawned at depth 2 or deeper appear when the `--forward-subagent-text` flag is set. Each one is keyed by the `tool_use` id of the Agent call that spawned it.

Kwame needs version 2.1.219 or later and must pass `--forward-subagent-text`. His dashboard can then match each nested subagent to its spawning Agent `tool_use` id and place it under the right parent in the tree.